The CTO of a tutoring startup has been given a firm monthly ceiling for AI spend. Her first instinct is to switch the whole product to a smaller Claude model.

On the Claude API, changing the model should come last, because it directly constrains how intelligent the product can be. Four free wins come first:

- Prompt caching reuses tokens on subsequent turns instead of reprocessing them.
- The Batch API defers non-interactive work to an asynchronous queue at 50% off.
- Input and output token management lets the model discover context through tools and gives it tighter generation constraints.
- Agent-loop efficiency keeps multi-turn context from compounding.

She works through these while measuring against an eval, a test set that scores product quality. Only if a gap to the budget remains does she touch the model, which keeps the intelligence ceiling as high as possible.